Which systems Claude is able to read from and write to, and whether it has been given the access and controls for more complex work, determine how much value a sales organization draws from it. That is Anthropic's argument: the result rests on what the organization has built around Claude. The claim comes from "Building an AI-native revenue organization," which Anthropic published on September 15, 2026.